**Can I treat Access Transparency as a complete log of every touch on our data?**

*I'd like to describe it that way in our internal wiki.*

That wording would overstate it. Access Transparency records access to your data by Anthropic personnel, and only for the things that Access Transparency covers.

One gap matters if you use Enterprise Frontier Safeguards (EFS, in beta), which requires storage that you own. On Claude Platform, meaning the Claude API set up in the Claude Console, Access Transparency has no record for data in customer-owned storage. A more accurate wiki line would be: "Access Transparency records when Anthropic personnel access covered data; on Claude Platform, data in our own bucket has no record there." An event arrives in your Activity Feed within 2 business days of the access it records.